Ravi's Claude Code mod, a JavaScript plugin with a counter pane, restores its saved count when a conversation is reset. His first version ran too often, including after compaction. His second version listed `'branch'` in its filter and never ran after `/branch`.

The hook listens to `classic.SessionStart`. That event fires after `/clear`, `/resume`, and `/branch`, which reset `$.state`, the mod's reactive session state. It also fires at startup and after compaction, and compaction doesn't reset `$.state`. A filter on `source` keeps the hook to the three resets, and `/branch` reports its source as `fork`:

```javascript
on('classic.SessionStart', { source: ['clear', 'resume', 'fork'] }, async ($, e, next) => {
  await loadCount($)
  return next(e)
})
```

`loadCount` copies the saved value from `$.store`, the mod's key-value store, into the `count` atom, a named `$.state` value:

```javascript
async function loadCount($) {
  const saved = Number((await $.store.get('count')) ?? 0)
  await update($, count, () => saved)
}
```